`resources.github_repository.checkout`, in the Anthropic Terraform provider's `anthropic_beta_deployment` data source, gives the branch or commit to check out for a GitHub repository attached to a deployment's sessions. Its default is the repository's default branch. Two nested read-only attributes sit under it. `branch` contains `name`, the branch name to check out, and `commit` contains `sha`, the full commit SHA to check out.